**Reference: Which Identity and Ownership Fields Each Applicant Completes**

Applicant type decides how much legal and financial detail Anthropic's Verification Portal requires. This reference covers applications opened from a software vendor's link, for zero data retention or Enterprise Frontier Safeguards (EFS, in beta) on Claude requests sent through that vendor's product.

Start by checking whether a form is needed at all. A company that already has Anthropic's approval bypasses the application, links its organization, and proceeds to finish setup.

For everyone else, the baseline includes the legal name and addresses, and a government ID with a selfie from an applicant whose identity the portal hasn't yet verified. The remaining fields vary:

| Field | Company | Public body | Private university | Public university |
| --- | --- | --- | --- | --- |
| Registration country and date | Give | Can skip | Give | Give |
| Registration number | Give | Can skip | Can skip | Can skip |
| Majority owner, with any record of ownership | Give | Can skip | Give | Can skip |
| Finance figure | Give | Can skip | Give | Can skip |
| Accreditation ID | Not asked | Not asked | Add | Add |
| Government web page naming the applicant | Not asked | Add | Not asked | Add |

The finance figure is at least one publicly available number, accompanied by its source. Revenue, valuation, funding raised and number of employees all qualify.

One exception narrows the skipped fields. Registration details are still due from a separate legal entity, and from a lab, enterprise or fund that a government owns or controls.

Legal, Finance and other teams hold most of these answers, so the applicant should request them early.